The curriculum director of a charter school circulated a paragraph for teachers to paste at the top of every Claude chat. It describes the school's lesson plan layout and its preferred terms for grade bands. Half the staff forget to paste it, and several are still using last semester's version.

Organization-wide instructions fit this need. The school has a Claude for Teachers organization, which is a free Claude Enterprise organization for US K-12 schools and districts, and its admins can set instructions for the whole organization in Organization settings. Because this is an admin control, the director hands her paragraph to the school's admin, who enters it there as the organization-wide instructions. The guidance then sits at the organization level, set once by an admin, and no longer depends on each teacher keeping a copy. The default model is set in the same Organization settings area.